**Instruction text and example text compared in the NIH/FDA protocol template**

FDA-Clinical-Protocol-Template.md, part of the clinical-trial-protocol skill in Anthropic's anthropics/healthcare repository, contains two types of text. Instruction text, in italics, says what content to include and is deleted afterward. Example text can be incorporated as written, tailored or deleted. Two topics show the difference.

**Stored specimens (Section 10.1.4, Future Use of Stored Specimens and Data)**

*The instructions* ask where specimens or other data will be maintained if not at the clinical site, how long storage lasts, and whether the site's Institutional Review Board (IRB) will review future studies. They also ask for confidentiality protections in those future studies, such as coded, bar-coded or de-identified specimens and audio recording transcripts with identifying information redacted.

*The example* stores de-identified biological samples at a Biosample Repository, with the participant's approval and as approved by local IRBs. The samples could be used to research the condition's causes, its complications and other conditions for which affected individuals are at increased risk, and to improve treatment. A code-link given to the repository connects specimens to each participant's phenotypic data while the participant's identity stays blinded.

**Safety oversight (Section 10.1.6)**

*The instructions* want the oversight type clearly identified, with any known responsibilities for safety and data integrity. The writer describes the composition of the Safety Monitoring Committee or Data Safety Monitoring Board (DSMB), how often interim data are reviewed, the final data analysis and the method of reviews. A separate DSMB Charter covers membership, responsibilities and administration in more detail.

*The example* picks a DSMB whose members have appropriate expertise and which meets at least semiannually on safety and efficacy data for each arm. Members should be independent from study conduct and free of conflict of interest; otherwise, measures should minimize perceived conflict of interest.